If research finds nothing relevant anywhere, or the question calls for specialized knowledge missing from the available sources, Claude is told to say "I couldn't find information about this. I recommend reaching out to [suggested expert/team] for a definitive answer." That outcome is rated Unable to Determine. An answer that is inferred, drawn from outdated or possibly unreliable material, or caught between contradictory sources is rated Low Confidence and needs verification before a customer sees it. Both levels are defined in the `/customer-research` skill of Anthropic's customer-support plugin.